Seconds after a teammate trimmed the tester list in the Claude Console, the logs of a travel-itinerary builder fill with two kinds of failure: `user_profile_billing_not_authorized` on many calls and a `401 authentication_error` on others. The on-call developer suspects two separate bugs.

A single action can explain both. The product is a Linked billing app, part of the Claude Platform OAuth beta, which bills requests to organizations that have linked to it. Removing someone from its **Test users** list ends every connection that person approved. New requests billing those organizations typically stop within about 10 seconds and are refused with `user_profile_billing_not_authorized`. A request made with an ended connection's access token can get a `401 authentication_error` instead.

The developer should check whether the failing requests belong to organizations the removed person connected, and have the error handling account for both responses.